A warning line shows up once each time a florist's gift-card message writer starts its Python Claude client, and the shop's developer almost ignores it. The container defines `ANTHROPIC_AUTH_TOKEN`, which was the intended login, but a leftover `ANTHROPIC_API_KEY` is defined too, and the code passes no credential.

On API version `2026-10-21`, an Anthropic SDK client in this position authenticates with the API key and leaves the token unused. A client holds one credential, and the key ranks first. The Python `anthropic` SDK v2 and the TypeScript `@anthropic-ai/sdk` v1 log a warning once when both variables are set, which is the line the developer saw.

Removing `ANTHROPIC_API_KEY` from the container lets the token be chosen. Passing the token in code also works, since the Python v2 client then does not consult the environment:

```python
client = Anthropic(auth_token=token)
```